A procurement officer at a manufacturer is updating the questions he sends to software vendors now that the company runs AI agents. He wants to know what to add. Anthropic's guide "Zero Trust for AI Agents" recommends applying to vendors the same expectations that it sets for open-source dependencies, whose security health it says should be evaluated. The place for this is the organization's third-party risk management process, the routine for assessing outside suppliers. The guide gives that process two questions to ask suppliers: how they are preparing for accelerated exploit timelines, and whether they are scanning their own code. The recommendation appears in the guide's discussion of supply chain and dependency risks for agentic systems.